An auto-repair chain is rebuilding its parts-ordering assistant on Managed Agents. The older version used the Messages API and attached the parts supplier's tool-server address and token to each call. The developer's first draft pastes both into the agent's definition.

Half of that draft is right. Use of Model Context Protocol (MCP) servers differs by product on Claude Platform. In the Messages API, the beta MCP connector takes `mcp_servers` and a matching `mcp_toolset` in `tools` on every request. In Managed Agents, the MCP servers are declared on the agent.

The token is handled separately. Each session supplies credentials by referencing a vault, and this arrangement keeps secrets out of the agent definition. The developer therefore keeps the supplier's server declared on the agent, removes the token from the definition, and has every session point to a vault that holds the credential.